**Configuration review: a proposed change for Claude Desktop on 3P**

The draft below changes four managed-configuration keys in a third-party (3P) deployment of Claude Desktop. All four have existed since version 1.2581.0.

| Key | Current | Proposed |
| - | - | - |
| `isDesktopExtensionEnabled` | unset | `false` |
| `deploymentOrganizationUuid` | existing UUID | new UUID |
| `otlpEndpoint` | blank | a loopback address |
| `otlpProtocol` | `http/protobuf` | `grpc` |

**`isDesktopExtensionEnabled`.** The author describes this as writing down the existing behavior, which is only partly true. The key lets Claude Desktop load desktop extensions (`.dxt` and `.mcpb` files), and when unset it is already off in a third-party deployment (on otherwise). An explicit `false` goes further and stops plugins' `.mcpb` bundles, our own included, which the unset state leaves running. Hooks would still run but could not check actions through a stopped server, and by default those actions proceed. For reference, turning the key on in this deployment would load only extensions already installed, without letting users install new ones.

**`deploymentOrganizationUuid`.** Please keep the existing value. Sessions, skills and plugins stored under the old UUID do not move to a new one.

**`otlpEndpoint`.** This is the destination for OpenTelemetry logs and metrics. Our Code sessions over SSH would send nothing to a loopback address. Use an address that the SSH hosts can reach.

**`otlpProtocol`.** `grpc` is appropriate only if the collector also accepts OTLP/HTTP at the `otlpEndpoint` address. Unless that is confirmed, stay on `http/protobuf` and use the collector's OTLP/HTTP receiver, usually port 4318.